**Q: I'm new to Claude Managed Agents on Amazon Bedrock. How do I give a session files and memory to work with, and is there a cap on how many things I can attach?**

List them in the optional `resources` array of the beta Create Session request, `POST /anthropic/v1/sessions`. Each entry is a resource for the session's sandbox, the place where the session's built-in tools run. There are four kinds:

- `memory_store` attaches a memory store.
- `s3_mount` mounts an S3 folder.
- `s3_object` copies in a single S3 file.
- `sandbox_path` points at a folder or file that the sandbox already holds.

Two separate caps apply: at most 8 `memory_store` entries, and at most 20 entries of the other three types counted together. Twelve `s3_mount` folders plus eight `s3_object` files would use up that second allowance. Sending `resources` as null is treated as leaving it out.